**We captured a week of traffic on Claude Fable 5.2 and found five different ways our harness invalidates thinking blocks. Should I start with the conversations that broke worst?**

Start from causes instead. Preserved thinking is the Claude API check that a replayed `thinking` block still matches the system prompt, tools and earlier messages that produced it. A severity tier describes the cause of an edit to that prefix, never a single conversation. A system prompt re-rendered with a date is tier 1 (accidental), a mid-conversation tool set change is tier 2 (fixable), and rolling truncation is tier 3 (recurring). Rank your five causes by tier first. Within a tier, order them by how much reasoning each one loses.